**Questions and answers: trends and clusters in Claude for Manufacturing**

*How does the root-cause-capa skill look for drift?*
This skill, part of Anthropic's Claude for Manufacturing plugin, has a statistical process control (SPC) check that plots the measured characteristic against computed control limits. The plot covers the run in question and the runs preceding it.

*Is a point outside the limits the only trigger?*
No. The check applies the standard run rules as well: a run of consecutive points on one side of the centre, a sustained trend, and points beyond two sigma. The report names the rule that triggered.

*What happens when nothing was measured?*
The check cannot work without measured values. Where the nonconformance report (NCR) has no measurements or carries `is_subjective: true`, the skill instructs Claude to skip the SPC check and explain why. Substituting a qualitative impression is ruled out.

*How does tool wear show up?*
In the clustering check, which asks whether failures group by some factor, grouping by position relative to a tool change points at tool wear. The skill notes that wear usually also shows as a trend rather than a cluster.

*What do the other groupings suggest?*
A cluster by machine or cell directs attention to equipment condition, tooling or a setup. A cluster by shift suggests training, staffing, a handover or an environmental swing overnight. Grouping by operator points at training or a gap in the work instructions. Failures that share a material lot point at the supplier, and the skill identifies this as the signal that routes into Chain 5.